# Worked example: a "Create Dev box" item in Claude Desktop

Suppose a team has a tool that provisions development machines, and wants developers to create one from Claude Desktop and run a Claude Code SSH session on it. The mechanism is an `sshHostCommands` entry, whose `command` names the program and arguments that build the machine and report its host.

**Step 1: try the entry on one computer.** Before distributing anything, add the entry to `~/.claude/settings.json`, or `%USERPROFILE%\.claude\settings.json` on Windows. This version is for macOS or Linux:

```json
{
  "sshHostCommands": [
    {
      "id": "devbox",
      "name": "Dev box",
      "command": "acme-dev create",
      "startDirectory": "~/project"
    }
  ]
}
```

`acme-dev create` is a stand-in for the team's own tool. `startDirectory` is the folder that Desktop selects on every machine this command makes. The item appears in the environment selector as **Create Dev box**, provided that local sessions are on and the computer meets the key's version and account requirements.

**Step 2: check what the tool prints.** Desktop reads the host from standard output, which must contain nothing else, and the command must exit with code 0. The simpler format is a single line, `host` or `user@host`, written like the `ssh_host` parameter of a `claude://code/new` SSH link:

```text
dev@devbox-1234.example.com
```

**Step 3: switch to JSON when a port is needed.** The other format is one JSON object. `sshHost` is required, and `sshPort` is optional and numeric:

```json
{"sshHost": "dev@devbox-1234.example.com", "sshPort": 2222}
```

If the object also carries `startDirectory`, that value replaces the `~/project` set in the entry.